Admin settings on a Claude Enterprise account include a confirmation step for Claude Code cloud sessions and Remote Control. When either feature is turned on there, the settings ask for confirmation and list the custom roles that have that permission. Anthropic's claude.com changelog gives the reason for the list: the person making the change can see who gets access before it happens.